# Self-test: predict the status code

Each scenario below is an Admin API request for organization webhooks, the Claude API beta in which Anthropic sends organization events to endpoints under `/v1/organizations/webhooks`. Assume that the beta header, credential, and role are all correct. Predict the response before reading the answer.

**1. A create request has a valid `url` and lists no event types.**
It returns `400`, and the message says what's wrong. An update behaves differently: an empty `enabled_events` list there leaves the endpoint's event types as they were.

**2. An update sets a `url` that violates the endpoint URL rules.**
It returns `400`, again with a message describing the problem.

**3. The organization has no default workspace.**
The request returns `400`.

**4. `enabled_events` contains a misspelled event type.**
Organization webhook endpoints don't accept that type, so the result is `400`. You can find the correct name in the error message, which lists the accepted types.

**5. A get request uses a `webhook_endpoint_id` copied from a different organization.**
No endpoint in this organization matches the ID, so the API returns `404`.

**6. The organization has HIPAA readiness enabled.**
Requests return `404`, because such an organization can't use organization webhooks.

**7. Anthropic never turned on organization webhooks for the organization.**
This is also `404`. An organization that doesn't have HIPAA readiness enabled and can't use customer-managed encryption keys requests access from its Anthropic account team.

**8. You send `"state": "enabled"` for a disabled endpoint whose URL an enabled endpoint already uses.**
The change would leave two enabled endpoints on one URL, so it returns `409`.